**`agentpolicy stop`, `status` and `resume`**

`agentpolicy stop` is the kill switch of the openshell-policy reference in anthropics/claude-quickstarts, which runs Claude Managed Agents sessions in NVIDIA OpenShell sandboxes. Its scope is a single session, all sessions of an agent, of an environment or of a profile (a kind of agent), or everything, on this sandbox host. `agentpolicy status` shows the stops in force along with the ledger that holds them, and `agentpolicy resume` lifts the stop that has the given scope.

```sh
agentpolicy stop --session sesn_... --reason "what happened"     # or --agent, --environment, --profile, --all
agentpolicy status
agentpolicy resume --session sesn_...
```